**Q: Enterprise-level recovery for agents: what does Anthropic's Zero Trust guide expect?**

A: Automated rollback with health checks. In Anthropic's "Zero Trust for AI agents" guide, Enterprise is the tier that most organizations with significant deployments should target. For recovery, it calls for automated deployment that verifies agent health, automatic rollback when those health checks fail, and a maintained deployment history that enables rapid reversion. The guide says that automating rollback this way removes human reaction time from the equation, catching compromised or failing agents before operators even notice. It builds on the Foundation tier's documented rollback procedures, since each tier strengthens the controls of the one before it.